`client.beta.sessions.resources` is the namespace for session resources in the Python and TypeScript SDKs for Claude Managed Agents (beta). Session resources are items attached to a session, such as a `file` or a `github_repository`. Both languages use the same five method names, and the one that attaches a resource is `add`, not `create`.

```
client.beta.sessions.resources.add
client.beta.sessions.resources.retrieve
client.beta.sessions.resources.update
client.beta.sessions.resources.list
client.beta.sessions.resources.delete
```